A crossword publisher's clue-writing agent pauses at its $1.25 limit. An editor's "just a little more" button sends the old limit plus one cent, `"126"`, and the update is sometimes refused.

The old cap is the wrong starting point on Claude Managed Agents (beta). The request that crossed the cap ran to completion, so consumption usually sits a fraction beyond it. A new `max_list_cost` must be strictly greater than the consumed list cost, the session's spend at public list rates, or the update fails with a 400 error.

The button should read the session's `usage.list_cost` and add a cent or more to that. If the session reports `"128"`, the smallest value to send is `"129"` (amounts are in cents). Matching the reported number is unsafe because it is rounded to whole cents and may be a fraction lower than the exact cost that the check uses.